A 404 error from `client.beta.user_profiles.eligibility_lists.list` (Python SDK, Claude API, beta `platform-efs-attestation-2026-11-05`) calls for two checks. Confirm that your company accepted the Platform Zero Data Retention terms, and confirm that the credential belongs to the organization serving your customers ("end customers"). Access can take a few minutes. Ask your Anthropic account team if the error continues or if the response's `data` list is empty. One case needs no fix: when your end customers apply to Anthropic directly for zero data retention, you don't get the list, so the 404 is expected.